**Q: The Skill and plugin security scanning setting is locked off in our Claude Enterprise organization. I assume users can just pick up their skills from the Import screen after migrating from Claude Desktop on our cloud provider?**

They can't. When **Skill and plugin security scanning** is locked off for a reason other than HIPAA, for example zero data retention or customer-managed encryption keys, skills don't migrate, and **Settings > Privacy > Import** doesn't offer them either. Tell users to upload their skills in **Customize > Skills** instead.

Plugins and plugin marketplaces still migrate in this situation, since they need only the **User-created skills** setting in **Organization settings > Plugins & skills > Policy**. HIPAA-ready organizations are a separate case: there, plugins and marketplaces don't migrate either.